The proposal-builder skill's gotchas file, in Anthropic's Small Business plugin, splits risk communication into two separate things. The proposal carries assumptions in neutral, customer-appropriate language. The chat message to the owner says bluntly what is actually worrying. As the file puts it, "The owner needs the honest read; the customer needs the proposal." It warns that mixing the two either alarms the customer or hides the risk from the owner.